**Q: Our codebase still has calls to a v1 API that was shut off, and I'd like my Agent Skill to carry that history. Where does it fit?**

Give it an "Old patterns" section, separate from the part of the Skill that states the current method. A `<details>` block works well: its `<summary>` names the legacy version and its deprecation date, and its body says that the endpoint no longer works.

```markdown
## Old patterns

<details>
<summary>Legacy v1 API (deprecated 2025-08)</summary>

The v1 API used: `api.example.com/v1/messages`

This endpoint is no longer supported.
</details>
```

Swap the placeholder endpoint and date for your own. This arrangement supplies the historical context you want without cluttering the main content of the Skill.